A systems administrator at a biotech firm is setting up a workstation for a colleague who will draft study plans with an AI tool, and she wants everything in place on the first day. The Clinical Trial Protocol skill in the GitHub repository anthropics/healthcare has three requirements. It needs the Python packages `scipy` and `numpy` for sample size calculations. It needs the ClinicalTrials.gov MCP server, the connector it uses to search for similar trials. It needs WebSearch to find FDA guidance documents. The last two serve the skill's Research step, which searches ClinicalTrials.gov and finds FDA guidance. She installs the two packages and makes sure the server and WebSearch are available in Claude Code. The README points to `SKILL.md` for complete installation and usage instructions.